Hikers ask a trail-conditions agent about closures, and it both searches the web and opens ranger-station pages. Its developer wants to know what a list of approved sites really achieves for each activity.

In Claude Managed Agents (beta) the setting is `allowed_domains` (`allowedDomains` in Java and PHP, `AllowedDomains` in C# and Go), and its role depends on the tool. On `web_fetch` it acts as a security control, since any URL the agent fetches can carry data to the site it points to; list only the sites the agent needs. On `web_search` it selects where results come from, so name sites you trust to be accurate. Because search results include text from pages, the list also decides whose text reaches the agent. One thing it leaves untouched is the query, which still goes to the search provider.